# Quick reference: tagging a Claude chat or session

Chat and session tags assign spend outside a project to a code, such as a charge code. They are available in eligible Claude Enterprise organizations, after an Owner allows the tag on chats and sessions.

## Adding a tag

| Where you are | What to do |
|---|---|
| Message box | Click "+" and select "Tags" |
| Chat or new Cowork task | Type `/tags` |
| Running Cowork task | Use the menu on the task's name |
| Claude Code terminal or VS Code (2.1.345 or later) | Type `/tags` |

Pick a value next. The limit is five tags per chat, with one value each. A tag starts counting at your next message. Let Claude finish before changing one, because remaining work may count under the new tag.

## Supported

- Chats outside projects on web and desktop, including Research
- Cowork, in the cloud or on your computer
- Claude Code in the terminal, on the web, in VS Code (2.1.345 or later), in routines, and in the desktop Code tab (sessions on your computer need Claude Desktop 19.9903.0 or later)

## Not supported

- Chats in a project and Claude Code with a project set, which use the project's tags
- Incognito chats and Claude Mobile
- Remote Control, self-hosted runners, and Cowork scheduled tasks in the cloud
- Claude for Office, Claude in Chrome, Claude Design, Claude in Slack and Microsoft Teams, Claude Meetings, Artifacts, and voice mode
- The Claude API and Claude Console
- Claude Code through Amazon Bedrock, Google Cloud Vertex AI, a gateway, or an API key